Get Bundle Plugins is an endpoint in Anthropic's beta organization API for Claude Tag. It uses the GET method, and its path carries the Bundle's identifier as `bundle_id`:

```
GET /v1/organizations/claude_tag/bundles/{bundle_id}/plugins
```

A Bundle holds a list of Plugins, and this call returns the identifiers of those Plugins for the Bundle named in the path.